A solo developer with a preferred document template, a specialized data pipeline, or fixed conventions for generating and deploying code has know-how that can be packaged once for Claude. The same is true of a team with brand formatting rules, company templates for notes and reports, or an in-house analytical procedure. On the Claude API, the feature that fits both is Agent Skills: folders of instructions, scripts and resources specified in a Messages request's `container`.